A help desk analyst receives a screenshot from an engineer: Claude Desktop says "Couldn't connect to" a newly provisioned server, and it never offered to trust the machine.

The analyst should ask the engineer to open **View details**. If it reads "SSH host key verification failed", a likely cause is `StrictHostKeyChecking yes`, which administrators can set in the OpenSSH client's system-wide configuration file, such as `/etc/ssh/ssh_config`. Where that setting applies and Claude Desktop connects with the device's OpenSSH client, `ssh` refuses a host whose key it can't verify, and the app doesn't ask the user to trust it. The new server's key needs to be on record: an administrator distributes it in the system-wide `known_hosts` file, such as `/etc/ssh/ssh_known_hosts`, or distributes a host certificate authority.